**Q: Honestly I've lost track of the Fable and Mythos versions. If I want the in-depth docs for both 5 and 5.1, is that four documents?**

It comes to two. The system cards, which hold the detailed documentation for Claude models, pair Fable with Mythos within each of those versions. For 5.1, Claude Fable 5.1 and Claude Mythos 5.1 are covered jointly at https://www.anthropic.com/claude-fable-5-1-mythos-5-1-system-card. For version 5, Claude Fable 5 and Claude Mythos 5 are covered jointly at https://www.anthropic.com/claude-fable-5-mythos-5-system-card. The split is by version rather than by model name, so choose the card whose number matches the model you use, and you will find the Fable and Mythos models of that version in it.